# Test Plan: Failure Scenarios for a Streaming Claude API Call in Python

**Code under test.** A terminal tool streams a story from `claude-opus-5-6` with the latest Anthropic Python SDK.

```python
import anthropic

client = anthropic.Anthropic()

try:
    with client.messages.stream(
        model="claude-opus-5-6",
        max_tokens=1024,
        messages=[{"role": "user", "content": "Tell a short story."}],
    ) as stream:
        for text in stream.text_stream:
            print(text, end="", flush=True)
except anthropic.APIStatusError as e:
    if e.type == "overloaded_error":
        print("\nOverloaded:", e.api_message)
    else:
        raise
```

A streaming request has three ways to fail, and each gets its own scenarios.

**1. Failure before the stream starts**

- The API sends an error response: expect the ordinary errors for a code or a status, with `APIStatusError` as the catch-all for error responses.
- The network fails or the request times out: expect `anthropic.APIConnectionError`, since no response exists. The code above has no branch for it, so record this as a gap.
- In both cases, any retries made by the SDK have failed before the tool sees the error.

**2. An error event, the API's way of reporting an error once streaming is under way**

- Type `overloaded_error`: expect the "Overloaded" line after the partial text.
- Any other type: expect the bare `raise` to pass the error upward.
- Expect no automatic second attempt, because the SDK doesn't retry after an error event.

**3. A connection that drops in mid-stream**

- Expect no error event.
- Don't assume that adding `except anthropic.APIConnectionError` covers this case, because that branch might miss it. Consult the SDK error types reference for what does catch it.